**Q: I'm new to the clinical-trial-protocol skill in anthropics/healthcare. Where does the actual protocol text from Step 2 end up?**

It goes into `waypoints/02_protocol_foundation.md`. The Protocol Foundation subskill, which is Step 2 and is defined in `02-protocol-foundation.md`, tells Claude to create this markdown file from scratch. A waypoint is a saved file that holds the result of a step, so an interrupted workflow can resume. The content order is fixed: the title page comes first, followed by protocol Sections 1-6. The skill's expected size for the file is about 100KB, or roughly 1,500 lines.